Offering Enterprise Frontier Safeguards (EFS) to one's own customers entered beta on Claude Platform on December 17, 2026. Two limits applied. The company making the offer had to be approved, and the customers receiving EFS had to be eligible. The beta label described the act of offering EFS to customers.